**Q: Total beginner here. What do I do to get from nothing to Claude Code in the desktop app? I can't even see anything labeled "Code."**

Setup in the Claude desktop app takes four steps:

1. Install the app. On macOS and Windows, download the installer and run it. On Linux, where the app is in beta, follow the Linux install steps.
2. Launch Claude from the Applications folder on macOS, the Start menu on Windows, or your application launcher on Linux.
3. Sign in with your Anthropic account.
4. Click the **Code** tab at the top of the sidebar.

The tabs may show only icons. In that case, hover over one to see its name. You'll need a Pro, Max, Ultra, Team, or Enterprise subscription.